**Q: A little notice popped up in Claude saying "Approaching 5-hour limit." Did I do something wrong, or am I about to get locked out?**

You haven't done anything wrong. "Approaching 5-hour limit." is Claude's usage limit warning, and it appears when your usage within a five-hour session is getting close to the limit set by your plan. The notice is only a warning, so you are not blocked at the moment you see it. If you keep going and actually reach your plan's limit, Claude replaces the warning with a blocking error message, "5-hour limit reached - resets [time]," which tells you when you can use Claude again.